A fourth-grade math teacher has a fractions lesson that needs versions for students below, at and above grade level. She asked to see a quick sketch in chat first, read it, and typed that Claude should go ahead. She wonders how many more exchanges stand between her and printable pages.

With Anthropic's k12-lesson-differentiation skill, found in the anthropics/k12-teacher-skills repository, the answer is none. Step 5 of the skill, called Output, happens in one turn, and that turn is the one in which she approves the draft. The draft itself is chat text only, so her go-ahead is what starts the teacher plan and three tier documents. Had she picked "Go ahead and build it" instead of "Quick draft first", Step 5 would have run immediately after the standards grounding and differentiation rules of Steps 2–3.